**Q: Which Amazon Bedrock features carried Aura Intelligence's role mapping project?**

Anthropic's case study on Aura Intelligence names two as essential to that project: model customization and prompt management. Amazon Bedrock allowed Aura to fine-tune foundation models on its proprietary datasets without managing additional machine learning (ML) infrastructure. Aura's classifications also have a geographic side, as technical leader Setareh Lotfi explained: "We do classifications across locations—from different metropolitans to different zip codes. Tying it down to smaller data subsets for user interaction has been crucial." Aura accesses Claude through Amazon Bedrock for its workforce analytics platform.